**Q: New to the Claude Agent SDK. I defined a tool and wrapped it in a server with `createSdkMcpServer`. What's left before Claude can call it?**

Two steps remain, and both are options you give to `query`. First, pass the in-process MCP server (it runs inside your application) through `mcpServers`. Second, put the tool's fully qualified name, in the form `mcp__{server_name}__{tool_name}`, in `allowedTools` to pre-approve its calls. With a server stored in `weatherServer` that holds a `get_temperature` tool, the TypeScript options are:

```typescript
options: {
  mcpServers: { weather: weatherServer },
  allowedTools: ["mcp__weather__get_temperature"]
}
```

Python spells the same two options `mcp_servers` and `allowed_tools`, for a server made with `create_sdk_mcp_server`:

```python
options = ClaudeAgentOptions(
    mcp_servers={"weather": weather_server},
    allowed_tools=["mcp__weather__get_temperature"],
)
```